A game studio exposes its build-status MCP server to Claude through a Claude Enterprise MCP tunnel. The developer deployed the Helm chart in a second cluster, following the same steps as the first time, including a setup token. Afterward, an Owner noticed a second entry under **Certificates** on the tunnel and asked where it came from.

The extra entry is expected. Every install of the tunnel stack that uses a setup token adds a certificate authority (CA) to the tunnel. On Helm, setup stores the CA and server certificate in the `mcp-tunnel` Secret. Each added CA counts toward the tunnel's maximum of two, so the studio's two installs now account for both. When planning further installs, the developer counts one CA per install with a setup token. Sharing the studio's own CA between clusters is the practice that keeps room for a CA replacement.